**We haven't revisited our gateway's list of permitted Claude API fields in a while. Nothing seems broken, so what could our users be missing on models with preserved thinking?**

They may have lost the ability to choose `"drop_block"`. That option is one of two ways to handle a kept turn whose thinking fails the prefix check after the caller's own code summarizes or cuts older turns; the other is removing the thinking. A gateway that admits only known fields blocks `"drop_block"` unless two items are on its list: the `thinking.block_binding` request field, and the `thinking-binding-controls-2026-08-01` beta in the `anthropic-beta` header. Add the two together. Letting the field through while dropping the beta header produces a 400 error for that request.